A data engineer has Claude send a note from his terminal session to a `claude -p` import job that bypasses permission prompts. Five minutes later the sending session reports that the note expired.

This is how Claude Code's cross-session messaging (v2.1.224 or later on macOS and Linux, v2.1.234 or later on native Windows) treats held messages in non-interactive sessions. With no `crossSessionInbound` value in effect, a session that bypasses permission prompts holds messages from a prompting session for approval. An interactive terminal would open an approval dialog, but a `-p` session can't show one.

Claude Code keeps the message until the `dialogExpiry` deadline instead, which is five minutes by default. If a mode or settings change allows the message before then, Claude Code delivers it. Once the deadline passes, it drops the message and reports it as expired to a sender it can reach.